**Q: I want Claude to act as a skeptical editor whenever I work on my newsletter, but not the rest of the time. Which feature handles that?**

Use project instructions. Defining a role or perspective that Claude should adopt within a project is one of their intended uses, and they apply only to chats in that project, so your other conversations are unaffected. They also serve three related needs: providing project-specific context, setting guidelines for a particular workflow, and establishing requirements for a specific set of tasks. In a newsletter project, you could describe the editor role, explain who your readers are, lay out your steps from draft to final copy, and list what every issue must include.